Three times in a row, pharmacologist Hiro has typed "make it better" under Claude's list of experiments, and he is still unhappy with what comes back. Privately he knows that the fourth item is the weak one, but he has never said so.

AI Fluency for Scientists (beta), a Claude Academy course, teaches in lesson 15 that the more specific the feedback, the better the next draft. Hiro should first decide which experiment is weakest and why, then send the lesson's prompt in the same chat, filling in the bracket:

```
I have feedback on these experiments. The weakest experiment is this: [the weakest experiment, and what's wrong with it]

Based on this feedback, give me some recommended improvements to all the experiments.
```

The prompt names one concrete flaw and then asks for improvements across the whole list.